**Which values does the preview parameter take?**

*Stream request to Claude Managed Agents failed with a 400 that names `event_deltas`. I passed `event_delta` as the value. Wrong?*

Yes. The value is the type of event you want previewed, and the beta event deltas feature accepts only two: `agent.message` and `agent.thinking`. A 400 naming `event_deltas` points to a value outside that pair. `event_delta` is the name of a preview event that you receive on the stream, so it isn't accepted as an input. Repeat the `event_deltas[]` query parameter once for each type you want. In the Python SDK, pass a list:

```python
with client.beta.sessions.events.stream(
    session.id, event_deltas=["agent.message", "agent.thinking"]
) as stream:
    for event in stream:
        print(event.type)
```

A request with more than 100 values also returns a 400.